**Zoom plugin for Claude, macOS Meeting SDK: the crawl picked up mostly API reference pages and far fewer docs pages, correct?**

Correct. The macOS Reference Map, a file in the Meeting SDK macOS skill of the partner-built Zoom plugin (anthropics/knowledge-work-plugins repository), has a part headed "Crawl Coverage Snapshot" that counts the pages captured from Zoom's two sites. It records `45` docs pages and `528` API reference pages for the Zoom Meeting SDK for macOS, so reference pages outnumber docs pages by more than eleven to one.

The map's docs link is https://developers.zoom.us/docs/meeting-sdk/macos/, and its API reference link is https://marketplacefront.zoom.us/sdk/meeting/macos/annotated.html. Both numbers come from a snapshot, so they describe what that crawl captured.